**Q: I assumed anything my mod puts in `$.store` follows me from my laptop into Claude Code cloud sessions. When would it not?**

It doesn't follow you. `$.store`, the key-value store a Claude Code mod uses for settings and history, lives on the session's VM in an Anthropic-hosted cloud environment. Two situations leave values missing. A newly started cloud session begins without whatever earlier sessions saved, whether those ran locally or in the cloud. A session you reopen after its VM was reclaimed comes back on a fresh VM, so even the values that same session saved are gone. Read each key with a default, such as `(await $.store.get('count')) ?? 0`, so the mod copes with both.